**My dream finished and the session that ran it got archived. So that transcript is gone now?**

It's still there. A dream in Claude Managed Agents (research preview) runs its pipeline in an underlying session, and when the dream reaches a terminal state that session is archived without being deleted, so the transcript remains available. Sessions are stateful resources in general: a transcript persists until you delete it. The same goes for the input sessions, which the dream never deletes or modifies.

Dreams are not eligible for zero data retention (ZDR), except for self-hosted Managed Agents under Legacy ZDR.

If you do remove transcripts, wait until the dream ends. Deleting an input session mid-run makes the dream fail with `input_session_unavailable`.